Mei builds a travel assistant with the Anthropic SDK for TypeScript, and one of the functions she lets the model call looks up train times. That function sometimes throws when its data provider is down. She wants to know whether the throw surfaces as a library error or goes somewhere else.

The rules the Claude SDKs share draw a line here: a failure inside a tool isn't an SDK failure. The CLAUDE.md file of `anthropic-sdk-typescript` says the tool runner sends such a failure to the model as an `is_error` tool result. In this repository the entry point is `toolRunner()`, hand-written in `src/resources/beta/messages/messages.ts`.

So the failed lookup reaches the model as a tool result marked `is_error`. It is handled differently from failures in SDK- or API-specific logic, which throw `AnthropicError` or a subclass.